Three checks are worth making before you permanently remove a Claude Enterprise MCP tunnel. Do you suspect a compromise? Then follow the procedure for responding to a compromised MCP tunnel instead. Will some other cluster or host go on serving the tunnel? In that case, remove one cluster or host only. Does the tunnel's claude.ai page display **Beta token** or a **Beta** badge, or is its **Connect tokens** section absent? That marks a research preview tunnel, and the guidance to read first is "Upgrading from research preview".